**Keeping Claude busy while a tool finishes**

When a tool needs time to produce its result, Claude no longer has to halt until that result arrives. A developer's app can report that the tool hasn't finished and send the outcome afterward, and Claude Opus 4.8 or a newer model can carry on with other work in the meantime. Anthropic calls this capability async tools. Developers can use it on the Messages API, where it is generally available, or on Claude Managed Agents, where it is in public beta. It is not offered in batch requests or to some organizations and platforms.